A new hire who hasn't joined any of your Claude Enterprise organizations can't be placed in a group with `POST /v1/organizations/rbac_groups/{rbac_group_id}/members`, which returns 404 for non-members. Name the groups in the invitation instead, and they are assigned on acceptance. With a key carrying both `write:members` and `write:rbac_groups`, send the Admin API request `POST /v1/organizations/invites` with the group IDs in `rbac_group_ids`, as in this Python SDK call:

```python
client = anthropic.Anthropic()

client.organization.invites.create(
    email="newhire@example.com",
    role="user",
    rbac_group_ids=["rbac_group_01UvWxYzAbCdEfGhIjKlMn"],
)
```